A product lead named Tomás is reviewing a developer's proposal to pull a meeting's underlying frames and samples into the team's desktop app. Before approving it, he wants to know what this kind of access is normally used for.

The partner-built Zoom plugin in the anthropics/knowledge-work-plugins repository answers this on its Raw Data Pattern page for the Electron Meeting SDK. Raw data flows, in which an app subscribes to meeting streams and handles the frames or samples itself, have three typical use cases listed there: local AI processing, quality monitoring, and compliance capture. Tomás can compare the proposal against that list. His developer wants to run a model on the user's own machine, which matches local AI processing. The page also cautions that raw data flows are advanced and require hardening.